Security, control and scalability as capabilities grow over time are the outcomes that the Claude marketplace page for Insider One promises. The page ties them to three properties that it assigns to all requests: each one depends on permissions, each is transparent, and each runs through predefined APIs. The requests in question are those made with Insider MCP, which lets AI-powered clients query the Insider One CDP and APIs in natural language.